Snow reports for a ski-resort app are written by Claude through Claude Platform on AWS, where Anthropic runs the models and AWS handles access and billing. Everything was built in `us-west-2`. The team now plans a second deployment elsewhere and hopes to change only the endpoint in its config file.

Changing the endpoint alone won't work. A workspace, the container that API requests target, is bound to a single AWS region, so one created in `us-west-2` can only be accessed through the `us-west-2` endpoint. The second deployment needs its own workspace. A new workspace is bound to the region of the endpoint called to create it, so the team makes the create call against the second region's endpoint.

That binding controls the gateway endpoint and where IAM, CloudTrail, and billing resources are scoped. It does not pin where inference runs; the `inference_geo` setting does that.